# Briefing: On-Call Kit and its test-fixture incident threads

**What the kit is.** On-Call Kit, published by Anthropic on GitHub as anthropics/oncall-kit, puts Claude in a team's incident channel. According to its README, when an alert fires Claude investigates and posts a first-pass diagnosis with a link behind every claim. A human decides what to do, and Claude then watches the fix land and records what was learned. The README labels the project a "Reference implementation. Not maintained and not accepting contributions."

**How it is built.** The kit relies on skills, which are markdown instruction files that each tell Claude how to do one job, such as triaging an alert or writing a handoff. No skill names a vendor. A generated file, `STACK.md`, maps each capability (metrics source, log store, pager, code host) to the tool that the channel has connected. A guided setup drafts playbooks from the team's own incident history.

**The fictional corpus.** The repository also ships made-up incident threads as test fixtures. An example is `test-fixtures/corpus/threads/INC-2027.md`, whose title is marked "FICTIONAL — test fixture". It imitates a chat conversation: `alerts-bot` announces that `runner-capacity` is firing on gpu-pool, and an engineer named Priya Shah then diagnoses the crash-looping agents as a mismatch between driver 535 and a toolkit expecting 550. She pins the driver version in the pool config and declares the incident resolved at `+63m`.

**How to read it.** The people, dates and failures in INC-2027 are invented, so the thread is not evidence of any actual incident at Anthropic or elsewhere. It is a compact example of an alert thread that runs from firing through diagnosis and fix to resolution.